A hobbyist who builds home-automation scripts on weekends returns to Claude Code after a month away and meets a capitalized notice about updated legal terms. She has both a personal and a club account and isn't sure which one it concerns.

Claude Code shows one of these two notices:

```
[ACTION REQUIRED] We've updated our Consumer Terms and Privacy Policy
[ACTION REQUIRED] An update to our Consumer Terms and Privacy Policy has taken effect
```

The fix depends on what the rest of the message says. If it tells her to run `claude`, she runs that command. If it gives a link, she opens the link. One more condition matters for someone with two accounts: when the message names a particular account, she must sign in to claude.ai as that account.